**Performance tips in the Claude Skills Cookbook**

The Claude Skills Cookbook (skills/README.md in anthropics/claude-cookbooks) gives four performance tips for working with Skills. Progressive disclosure means Skills load in stages to minimize token usage. Batch operations means processing multiple files in a single conversation. Skill composition means combining multiple skills for complex workflows. Cache reuse means using container IDs to reuse skills that have already been loaded.